Code that caps Claude's thinking with a `budget_tokens` value is relying on a deprecated mode of the Claude Messages API. That field is required by, and belongs only to, the `thinking` type `"enabled"`, which turns on extended thinking and also allows the optional `display` and `block_binding` fields (the latter under the `thinking-binding-controls-2026-08-01` beta). The choice between modes follows one rule: if the model accepts `"adaptive"` as well as `"enabled"`, use `"adaptive"`, where Claude determines whether and how much to think. Claude Opus 4.5 and Claude Haiku 4.5 don't accept `"adaptive"`, so `"enabled"` is how they think.